**I'm a bench biologist and I've never really used AI. Would the Claude Academy science course be over my head? I assume it's for computational people.**

It isn't limited to computational scientists. AI Fluency for Scientists, a beta course on Claude Academy, is written for working scientists in the life sciences, whether they work at the bench, computationally or in clinical settings. No AI experience is needed, so a bench biologist who is new to AI fits the intended audience. The lessons are short, between 2 and 7 minutes each, and most of them are hands-on exercises that you carry out in Claude.